The **Versions** tab on a plugin's page in the developer portal for Anthropic's directory lists each commit that the directory has scanned, together with the result of its checks. To reach it, go to claude.ai/directory/manage and open the plugin from **Submissions**. The plugin's page also gives the reason whenever the newest version isn't live.